A hobbyist developer builds the container for Anthropic's long-horizon coding agent demo, pushes it to ECR and opens a GitHub issue. Nothing happens. The issue gets no error message and CloudWatch shows nothing either. She ran a plain `docker build` with no platform flag.

The demo, in the archived repository `anthropics/riv2025-long-horizon-coding-agent-demo`, builds full-stack applications from GitHub issues using AWS Bedrock AgentCore and the Claude Agent SDK. Its `LEARNINGS.md` explains that AgentCore runs on Graviton, so the Docker image must be ARM64. Building without the platform flag produces an amd64 image that fails to start silently, with no error surfaced to GitHub or CloudWatch.

The file says to always build with this command, where `<ECR_URI>` is the ECR repository URI from `make show-config`:

```bash
docker build --platform linux/arm64 -t <ECR_URI>:latest .
```